A skill written in bun TypeScript can get a document's text without launching a shell command. In Anthropic's Claude for Healthcare plugin, it imports two functions from `"../doc-extract/scripts/extract"`. First, `const lit = resolveLit([myRoot])` resolves liteparse's `lit` bin, additionally checking `myRoot/node_modules/.bin/lit`. Next, `const text = extract(lit, "/path/to/file.pdf")` yields either a string or `null`. Both functions belong to the doc-extract skill, which recommends this import route for code already in bun TS.